Priya runs a high-volume clinic and finds the label at the top of student drafts repetitive. She asks whether her practice-area settings can drop it, along with the reminders to verify things.

They can't. According to the `/legal-clinic:build-guide` skill in the legal-clinic plugin of Anthropic's claude-for-legal repository, "The guide changes posture, not guardrails." Posture means the pedagogy setting (`assist`, `guide` or `teach`) that decides how much a skill does versus the student. A guide cannot make a student skill skip three things:

- the AI-assisted header, `[AI-ASSISTED DRAFT — requires student analysis and attorney review]`
- the confidence flags
- the verification prompts

The skill describes these as shared-guardrail baselines. Priya can choose `assist`, the fastest posture, for her busy docket, and student outputs will still carry the header, flags and prompts.